**An instruction in a few-shot example never reaches the model**

If a system instruction inside hand-written few-shot examples or an imported transcript has no effect on a Claude API request, check whether it carries `clear_at: "next_user_message"`. With an assistant turn and then a user message following it, that beta turn-scoped message is already cleared on the first request. Two fixes exist: remove the `clear_at` field so the text renders every time, or delete the message if it isn't needed. Neither fix is appropriate when replaying a real conversation containing thinking blocks returned by Claude, where all messages stay unmodified, `clear_at` values included.